Data from the Usage and Cost API (legacy, supported for Claude Console organizations) helps with both product monitoring and rate limit optimization. Teams can watch product performance, measure whether a change to the system improved it, and set up alerting. They can also tune features such as prompt caching, or rework specific prompts, so that their allocated rate limit capacity is used efficiently.